Beatriz has just taken over as manager of a clothing shop that runs on Bling. She does not yet know which questions to ask each day, and she would prefer a ready starting point to designing her own routine for reviewing the shop.

Bling MCP, a Claude marketplace plugin that connects a Bling account to Claude, comes with what it calls pre-built business skills. These are ready-to-use workflows, so Beatriz does not have to assemble them herself. The workflows include Daily Retail Cockpit, Stockout Radar and Financial Health diagnostics.

To reach them, she adds Bling MCP with "Add to Claude" and signs in through OAuth. The skills sit alongside the plugin's other capabilities, such as identifying items near stockout (close to running out) and viewing daily revenue summaries and cash flow.